**Closing the loop in the fraud-detection skill**

The healthcare plugin in Anthropic's anthropics/healthcare GitHub repository includes a fraud, waste and abuse detection skill that turns a claims dump into referral packets for investigators. It relies on 22 deterministic detectors, numbered D1 to D22, and then has Claude adjudicate the judgment calls that a rule engine cannot make. Its outputs describe indicators consistent with a scheme and are not a determination of fraud.

The skill has a follow-up step, described in PROPOSE-DETECTORS.md under the heading "Propose new detectors — close the loop." The step runs after a sweep of the claims and mines patterns that D1-D22 don't cover.

Two kinds of proposal come out of it. A deterministic detector is a code stub for a pattern that a query can catch. An adjudicate-time check is written guidance for a recurring pattern that needs judgment.

The bar for the first kind is deliberately high. A candidate is proposed as a deterministic detector only when it passes every one of five scrutiny gates:

1. determinism
2. citation
3. false-positive sweep
4. non-duplication
5. reference availability

PROPOSE-DETECTORS.md introduces these gates as "why most candidates won't make it."

Clearing the gates still produces only a proposal. A person reviews each one and merges it, and the process commits nothing automatically. In the document's words: "Human reviews and merges. Nothing auto-commits."